An app that chats with Claude through the Claude API should keep every block, or piece, of each reply in its conversation history, including the thinking blocks that precede the answer. In Python, one value covers that need because it holds the entire reply. Looping over it visits each block in turn:

```python
for block in response.content:
    if block.type == "text":
        print(block.text)
```

That loop prints only the answer, while the value to save in the history is `response.content` as a whole.